**So I'm tweaking my slide agent in the Eval-Driven Agent Development workshop, and I'd love to know whether each change helped. How do I compare against where I started?**

Record a baseline, which is a stored score that later runs are measured against. The first time you grade in this Anthropic workshop, add the `--baseline` flag:

```bash
npm run eval -- --all --baseline
```

That run's score is saved as the baseline, and future eval runs show deltas, meaning differences, against it. If you want to look at the stored baseline eval results again, you can do so at any point with a separate script:

```bash
npm run show-baseline
```